Copying a setup recipe from one language to another tripped up a developer at a weather-alert startup. His TypeScript notifier reached Claude on Azure through a special package, so he went looking for the matching special package for a Python forecasting job.

The two SDKs install differently for Claude in Microsoft Foundry. TypeScript has a dedicated package, and Python uses the main Anthropic SDK.

```bash
# Python
pip install -U "anthropic"

# TypeScript
npm install @anthropic-ai/foundry-sdk
```

If the services authenticate with Microsoft Entra ID, each also needs the Azure Identity library:

```bash
# Python
pip install azure-identity

# TypeScript
npm install @azure/identity
```

His Python job therefore ends up with `anthropic` and `azure-identity`, while the notifier keeps `@anthropic-ai/foundry-sdk` and `@azure/identity`.